**Authenticating Claude Code to Amazon Bedrock without AWS credentials**

Claude Code can reach Amazon Bedrock with a single bearer token as a substitute for an access key or an AWS profile. That token is called an Amazon Bedrock API key, and it works for no other AWS service. To have Claude Code use it, export it under the name `AWS_BEARER_TOKEN_BEDROCK`. Bash and Zsh take `export AWS_BEARER_TOKEN_BEDROCK=your-bedrock-api-key`, and PowerShell takes:

```powershell
$env:AWS_BEARER_TOKEN_BEDROCK = "your-bedrock-api-key"
```